Anneke, a technical translator who works mostly from the keyboard, wants to see which background scenes she can choose in Claude Code desktop. She opens a picker, presses Escape, and it stays on screen.

The picker is the card from Anthropic's Theme examples plugin. Two commands show the choices:

```
/custom-theme
/custom-theme list
```

The first shows a card with every theme and a preview button. The second names all twenty themes. Both group the themes under the kind of window, light or dark, that each is made for.

What Anneke ran into is a known limit: with the keyboard alone, Escape does not put the `/custom-theme` card away. Its close button does, and so does choosing a theme on it. Closing the card does not return focus to the prompt field, so she has to move back there herself before typing.